**Harmless but useless change in my winning Claude API config: keep or cut?**

Cut it. In a measured latency search, where many changes to a Claude API workload are weighed on an eval, every kept change is removed once from the chosen result to see what it contributes. When that removal changes nothing measurable on the thing the change targets, the change comes out of the result. The reasoning is that fewer changes is better.

Make the comparison on the change's own target. An earlier "kept" status, earned when the change was measured by itself against the baseline (the current setup), doesn't protect it once it shows no measurable effect inside the result.